Mateo, a front-end developer, started writing JavaScript so that Claude Code would run `npm test` without asking. His teammate Hana wants something different: deploy commands refused only while she is on a certain Git branch.

Mateo needs no code. For a fixed command or path, a Claude Code permission rule such as `Bash(npm test)` is the right choice, and he can delete his draft.

Hana's decision depends on what is true at the moment of the call, so it belongs in a mod. A mod's hook is a function Claude Code runs when a named event happens, and `tool.check` is the event where Claude Code decides whether a tool call may run. A `tool.check` hook can look up the current Git branch, or read a value another hook recorded, and then decide the call on that basis.